**What's the `sed` and `printf` business at the end of the no-gap MCP tunnel procedure doing to my `.env`?**

It saves the new Compose project's name. On a Claude Enterprise MCP tunnel running under Docker Compose, the last step retires the first project (`OLD`) and records the second (`NEW`) in one command:

```bash
docker compose -p "${OLD:?}" stop tunnel-client && docker compose -p "${OLD:?}" down &&
  sed -i."${NEW:?}" '/^COMPOSE_PROJECT_NAME=/d' .env && rm ".env.$NEW" &&
  printf '\nCOMPOSE_PROJECT_NAME=%s\n' "$NEW" >> .env && unset OLD NEW
```

`sed` deletes any existing `COMPOSE_PROJECT_NAME` line, `rm` removes `.env.$NEW`, `printf` appends a line with the new name, and `unset` clears both variables. Afterward, `docker compose ps` without `-p` lists the new project's containers.